A freelancer is writing a website-building assistant in Python. Projects run through many rounds of revisions, and he wants the smallest working setup that keeps a long chat going by condensing earlier turns.

Threshold compaction fits: this beta feature has the API summarize older context once input tokens reach a threshold, 150,000 by default. With the Python SDK and Claude Opus 5.6:

```python
client = anthropic.Anthropic()

messages = [{"role": "user", "content": "Help me build a website"}]

response = client.beta.messages.create(
    betas=["compact-2026-01-12"],
    model="claude-opus-5-6",
    max_tokens=16000,
    messages=messages,
    context_management={"edits": [{"type": "compact_20260112"}]},
)

messages.append({"role": "assistant", "content": response.content})
```

The `betas` list carries the beta header, and the `compact_20260112` edit enables the feature. The final line appends the whole response, including any `compaction` block that holds a summary, so the conversation can continue.